Priya runs operations for a small logistics firm, and her day is split across a dozen apps. When she chats with Claude, she wonders whether there is one place to look for add-ons that connect those conversations to the software her team already relies on.

That place is the Plugins page of the Claude marketplace, at claude.com/marketplace/plugins. The page describes its purpose in one line: "Bring the tools you already use into every Claude conversation." It lists 2453 plugins, each shown with a short description of what it does. Among them are plugins for CrowdSec, CKEditor 5, Val Town and Informatica Intelligent Data Management Cloud. Priya can open that address and read the descriptions to see whether any of the 2453 entries matches a tool that her firm uses.